Nobody at a small event-photography studio has set up anything with Anthropic as a developer; the owner simply chats with Claude. Her freelance programmer is asked to let clients open their galleries with a Claude account, and he wants to know what must exist before he writes code.

The feature he needs is Sign in with Claude, a Beta Service, and it has an organizational prerequisite. The developer needs a Claude Console organization on the first-party Claude API, which is `api.anthropic.com`.

So the programmer's first check is whether the studio has such an organization. With that in place, he registers the gallery product as an OAuth app and gets its client ID, then builds the login flow on top of it.